**Better guidance without replacing the main model**

A subtitling studio has tuned its prompts around the Claude model that drafts translations, and doesn't want to retest them. What it wants is sharper guidance on idioms from the second model that the drafter consults. An editor dashboard currently prints that guidance as plain text.

The studio uses the advisor tool (beta), where the drafting model is the executor and the consulted model is the advisor. The advisor can be upgraded alone: set `model` in the advisor tool definition to `claude-fable-5-2`. No executor model refuses that advisor, so the drafter stays as it is.

The dashboard needs attention first. Advice from a Claude Fable 5.2 advisor comes back encrypted, so code that reads the advice text has to be checked against the advisor tool's result variants before the switch. Changing the advisor's `model` is also an edit to `tools`, so make it in new conversations.